**Q: I ran the Claude Cookbook orchestrator example and it felt slow. Aren't the workers supposed to run at the same time?**

Not in that implementation. The Python code in the Claude Cookbook recipe "Orchestrator workers" (December 19, 2024) processes workers sequentially. After the orchestrator LLM plans the subtasks, the worker LLMs that perform them run one at a time, so each call waits for the previous one to finish.

For better performance, the recipe suggests parallelizing the worker calls, using either `asyncio` or thread pools. That change is left for you to make. It doesn't reduce the number of calls, which stays at N+1: one orchestrator call plus one for each of the N workers.